On Claude Platform on AWS, on Claude Models on Google Cloud (Anthropic managed) and on the Claude API, developers can store an end user's third-party credentials and reference them at session creation. The capability is Managed Agents vaults, a beta feature on each of those platforms, with beta header `managed-agents-2026-04-01`. Data retention has conditions worth checking first: a session's transcript is kept until it is deleted, and eligibility for zero data retention (ZDR) is limited to self-hosted Managed Agents under Legacy ZDR.